**Q: I teach at a US middle school. My understanding is that the individual Claude for Teachers plan costs nothing and still comes with curriculum connectors. Is that right?**

Yes. Anthropic's Claude for Teachers plan for verified US K-12 teachers is free. It includes an account with access to premium Claude features, Skills for teaching workflows, and connectors to evidence-based curriculum, including Learning Commons. Learning Commons is the connection that gives Claude access to academic standards across all 50 states. The plan also states that "Models are never trained on your conversations." The offer is for verified teachers across US school systems, extra usage limits apply, and prices and plans are subject to change at Anthropic's discretion.